**Which tools does Claude's iMessage extension expose? Exact names, please.**

The Read and Send iMessages extension in the Claude marketplace lists four tools:

- `send_imessage`
- `search_contacts`
- `read_imessages`
- `get_unread_imessages`

Three of the names refer to iMessages and one refers to contacts. Note that `send_imessage` is singular, while `read_imessages` and `get_unread_imessages` are plural. The extension as a whole lets Claude send, read and manage messages through Apple's Messages app, using macOS automation features. It requires the user's explicit permission through macOS security prompts before it accesses Messages or Contacts.